During review of a greenhouse-sensor report writer, someone flags what looks like a typo: the pod spec says 600 seconds and the Anthropic-side config says 3600. Both numbers come from Anthropic's example Kubernetes setup for Claude API Workload Identity Federation (WIF), and they are separate settings kept in separate places.

The first belongs to the projected service account token, the JWT that Kubernetes mounts into the pod:

```yaml
- serviceAccountToken:
    audience: https://api.anthropic.com
    expirationSeconds: 600
    path: token
```

Kubernetes rotates that file before the `expirationSeconds` period is over. The second sits in the federation rule, the resource that maps the pod to an Anthropic service account, beside the scope and workspace:

```json
"workspace_id": "wrkspc_...",
"oauth_scope": "workspace:developer",
"token_lifetime_seconds": 3600
```

The example leaves these values different, so the reviewer's finding is not a copying mistake.